**Q: I administer our school district's Claude for Teachers organization. I went to Organization settings > Data and privacy looking for a HIPAA option and there's nothing there. Am I missing a permission?**

No permission is missing. HIPAA configuration isn't offered to Claude for Teachers school and district organizations, which is why no HIPAA option shows up under Organization settings > Data and privacy.

Student data in Claude for Teachers organizations falls under a different framework: the K-12 Terms of Service and the K-12 Data Processing Agreement, with FERPA-configured protections. Those are the terms that govern how your district's organization handles student data.